A corporate counsel at a large company is responsible for reporting officers' and directors' stock trades. His team aims to file faster than the legal deadline, and he wants that habit recorded in his tools.

The §16 reporting questions in the cold-start-interview skill capture it. The skill belongs to the corporate-legal plugin in Anthropic's claude-for-legal repository, and these questions appear when the Public Company module is active. The skill notes that the SEC requires Form 4 to be filed within 2 business days and that internal targets are often tighter, so it asks for the company's own target.

Two more questions complete the group. One asks who tracks §16 filer transactions: the user, outside counsel, IR or a combination. The other asks whether the insider trading policy requires pre-clearance and who approves it. His answers are stored under `## Public Company` in the plugin config.